**Keeping an organization's agent report away from personal plugins**

In Claude Code, the report from an organization's agent, or from a fork of its skill or command, is neither rewritten nor consumed by a plugin that a person installed. The built-in sec-default mod enforces this by reading the pinned `e.provider.tier` on `agent.report`, and it applies the same test to `agent.offer`, `agent.spawn`, `tool.describe` and `command.describe`. Subjects from the organization's `prepend` or `append` tiers (a policy MCP server, the managed folder, a policy-installed plugin) skip the user tier of personal plugins. Those whose provider is `core`, `builtin` or `user` go through the chain normally.